Importing `ToolError` from `@anthropic-ai/sdk/resources/beta/messages` gives a tool in the Anthropic TypeScript SDK a way to tell the model that a call failed. The tool throws it from `run`, the function that performs the tool's work. Its argument must be a string or text blocks, since the Claude API rejects an error result that holds any other content. Here `findOrder` is the application's own function.

```typescript
import { betaZodTool } from "@anthropic-ai/sdk/helpers/beta/zod";
import { ToolError } from "@anthropic-ai/sdk/resources/beta/messages";
import { z } from "zod";

const orderTool = betaZodTool({
  name: "lookup_order",
  inputSchema: z.object({ orderId: z.string() }),
  description: "Look up an order by its ID",
  run: async (input) => {
    const order = await findOrder(input.orderId);
    if (!order) {
      throw new ToolError(`No order found: ${input.orderId}`);
    }
    return order.summary;
  }
});
```